**Briefing: How Anthropic's retail guide frames the pilot stage**

Step 2 of Anthropic's Enterprise AI Transformation Guide for Retail is titled "Launch a pilot." The guide describes a successful retail pilot as one that delivers quick wins, builds organizational capability and shows clear return on investment (ROI).

*Selection criteria.* Retailers are advised to pick projects that do three things. They should show how versatile AI is across business functions. They should keep risk to brand reputation and customer satisfaction low while producing as much learning as possible. They should also create momentum toward enterprise-wide adoption.

*Where the early returns are.* Retail demands fast results, the guide notes, unlike some industries with long development cycles. Consumer-facing AI experiences capture headlines, but the guide says the fastest ROI often comes from operational workflows: demand forecasting, vendor management, compliance documentation and inventory optimization. It calls these back-office uses "unglamorous" and argues that they deliver measurable savings without customer-facing risk. They also build capability and executive support before a retailer expands to higher-visibility applications.

*Recommended starting points.* Three strategic pilot projects are named as delivering rapid value for retail organizations:

1. Demand forecasting and inventory optimization
2. AI-powered customer service and support
3. AI-powered content generation and marketing optimization

The first of these covers two of the operational workflows that the guide lists as frequent sources of the fastest ROI.